The wait tool's declaration is a single object in the `tools` array of a Claude Messages API request. It belongs to async tools, the feature for returning slow custom tool results later, and it lets Claude pause until a result comes in.

```json
{ "type": "wait_20261101", "name": "wait", "max_wait_seconds": 600 }
```

Two fields are fixed: `type` must be `wait_20261101` and `name` must be `wait`. The third, `max_wait_seconds`, is optional. No beta header is needed for async tools, but the model has to be Claude Opus 4.8 or newer, because older models answer a request containing this entry with a 400 error.